**Does the folder allowlist in Claude Desktop on 3P also fence in the shell commands a Code session runs? We have some Windows machines.**

The Code sandbox is the only thing that confines a Code session's shell commands in Claude Desktop on third-party (3P). Where the sandbox applies, commands can't change most files outside the roots listed in `allowedWorkspaceFolders`. They can still read files outside those roots, except in the locations that `blockReadsOutsideWorkingDirectories` hides if you set it. The sandbox doesn't apply on Windows devices or on hosts without the sandbox dependencies. On those machines the allowlist doesn't confine shell commands, `blockReadsOutsideWorkingDirectories` hides no files from them, and only some commands need approval.